Private endpoints aren't supported for Claude's customer-managed encryption keys (CMEK) on Azure Key Vault, which is why the vault's `publicNetworkAccess` property must read `"Enabled"`. You can still restrict who reaches the vault. A deny-by-default vault qualifies as long as Anthropic's outbound IP addresses are listed in `ipRules`, and your own `az keyvault key` commands then have to come from an allowed address. The property that selects the default is `networkAcls.defaultAction`, set to either `"Allow"` or `"Deny"`.